A solar-panel installer runs quoting agents on a self-hosted Claude Managed Agents server. While browsing the company's secret manager, the new infrastructure engineer finds nothing from that server and wonders where the agents' vault credentials ended up.

They are in the server's database. Vault credentials stay there whenever `secret_store.type` is unset, and the setting has no default. To keep them in an external secret manager, set `secret_store.type` in the server's YAML settings file to one of four values: `aws_secrets_manager`, `gcp_secret_manager`, `azure_key_vault`, or `hashicorp_vault`.

Setting a type makes `secret_store.prefix` required. The prefix is the start of the name of every secret that the server creates. Each type also has a required location setting of its own, such as `secret_store.region` for AWS. Restart the servers after the edit and check that they started.